**When the Code tab in Claude Desktop applies managed settings through a gateway**

Managed settings take effect in Claude Desktop's Code tab in a case added on October 14, 2026, with Claude Code 2.1.300. The case involves a gateway that Anthropic operates and that serves the hostname of the session. Such a gateway has to be reachable at start. The Code tab acts this way when that gateway is the one named by `forceLoginGatewayUrl`.